**`IZoomVideoSDKDelegate`**

`IZoomVideoSDKDelegate` is the base class that a Win32 app derives from to receive Zoom Video SDK callbacks. The Zoom plugin's Windows UI guide says the derived class must implement all 80+ callbacks. Its example, `CustomZoomDelegate`, keeps a pointer to the app's manager class and shows two of the overrides, `onSessionJoin()` and `onUserVideoStatusChanged`:

```cpp
class CustomZoomDelegate : public IZoomVideoSDKDelegate {
private:
    ZoomSDKManager* m_pManager;
    
public:
    void onSessionJoin() override {
        m_pManager->OnSessionStatusChanged(SessionStatus::InSession, "Joined");
    }
    
    void onUserVideoStatusChanged(IZoomVideoSDKVideoHelper* helper,
                                  IVideoSDKVector<IZoomVideoSDKUser*>* userList) override {
        // Handle video status changes
    }
    
    // ... implement all 80+ callbacks
};
```